**Q: My pull request to one of the official MCP SDKs is waiting for review. Should I ask the SDK Working Group to look at it?**

PR review belongs to the maintainers of that particular SDK. Day-to-day maintenance of an individual official Model Context Protocol SDK, meaning issue triage, PR review, and releases, is outside the scope of the MCP SDK Working Group. The SDK's maintainers also decide its releases, versioning, and API design autonomously.

To find the right people, check MAINTAINERS.md in the modelcontextprotocol/modelcontextprotocol repository on GitHub, which lists the maintainers of each official SDK. The working group deals with matters that span SDKs, such as tier reviews and release coordination.